**What request body does the Claude API token endpoint expect for a federated JWT?**

*I've done OAuth JWT bearer grants before and was going to send form fields. Same here?*

Send JSON. A direct Workload Identity Federation exchange, which trades an identity token such as one from AWS STS for a Claude API access token, uses `content-type: application/json` at `https://api.anthropic.com/v1/oauth/token`. With the token in the shell variable `JWT`:

```bash
curl -sS https://api.anthropic.com/v1/oauth/token \
  -H "content-type: application/json" \
  -d @- <<JSON
{
  "grant_type": "urn:ietf:params:oauth:grant-type:jwt-bearer",
  "assertion": "$JWT",
  "federation_rule_id": "fdrl_...",
  "organization_id": "00000000-0000-0000-0000-000000000000",
  "service_account_id": "svac_...",
  "workspace_id": "wrkspc_..."
}
JSON
```

The JWT travels as `assertion`. Replace the placeholders with your own values: the federation rule ID starts with `fdrl_`, the organization ID is a UUID, the service account ID starts with `svac_`, and the workspace ID starts with `wrkspc_`.